# How to connect Sentry to Claude Tag

These steps give Claude Tag access to Sentry so that Claude can read errors from the projects you choose.

1. **Create the token in Sentry.** Open Settings → Developer Settings → Internal Integrations and create an internal-integration token, not a user auth token. Scope it to the projects Claude should read. Sentry explains the process at https://docs.sentry.io/integrations/integration-platform/internal-integration/.
2. **Open the connector list.** Go to **Organization settings > Claude Tag > Claude's connectors**, click **Add**, and select **Sentry**.
3. **Complete the connect form.** Paste the API key from Sentry into **Claude's auth token**. **Allowed websites** is preset to `sentry.io`. If you run self-hosted Sentry, use your own hostname there instead.
4. **Include the plugin.** The Sentry plugin from Anthropic's plugin marketplace is how Claude knows how to call the API. When the form offers to include it, keep that box selected. When it does not, add the plugin on the **Skills and plugins** tab.
5. **Save.** Click **Connect**. Be aware that the first credential added for a service from the **Claude's connectors** tab is on in every workspace and channel from the moment it is saved, so settle any narrower reach before this click.
6. **Check the result.** Start a new thread in a channel where the connector is on and ask:

```text
@Claude what can you access from this channel?
```

Once the connector is live, Sentry is among the items Claude lists.